If an AI security server is asked about a member's file and stays silent, the result for that claude.ai upload comes from the **Failure handling** setting. In the normal case, the upload is held until the server responds with its verdict. The period allowed for that response in an Inference hooks file check (beta, Claude Enterprise) is chosen by the organization, through the setting named **File verdict timeout (ms)**.